**Roughly how much does one advisor consultation add to a session? A real example would help me.**

One measured run comes from the Claude Cookbook advisor example, published July 23, 2026. A Claude Managed Agents working agent (beta header `managed-agents-2026-04-01`) designed a refunds API and consulted its advisor, recorded on the thread as `claude-opus-5`, one time. That consultation used 603 input tokens and 2,468 output tokens and cost $0.07.

The session as a whole used 15,553 input tokens and 8,491 output tokens and cost $0.21, with the advisor's share already included. Those numbers describe that single run. A consultation has no per-consultation cap, so read `usage.list_cost` on your own advisor threads to see what yours cost.